A recruiter built reusable instructions that have Claude draft interview questions, and later edited out a paragraph about a role that had been cancelled. He asks a colleague in IT whether the old wording survives anywhere on his computer. What he built is a skill, and in Claude Desktop on third-party (3P) the skills that a user created or uploaded are kept in `local-agent-mode-sessions/skills-plugin/` in the application-data directory. The answer depends on the app version. In Claude Desktop 20.10192.0 or later, that folder also holds up to 20 earlier versions of each skill, and those can include content that the user has since removed. His deleted paragraph can therefore remain in one of the earlier versions stored there.